Before trying an email assistant, an HVAC contractor wants to see what a morning summary would look like. The triage rules of the inbox-manager skill in Anthropic's Small Business plugin include a worked example built on a made-up business, Okonkwo Mechanical, whose owner Ray has 63 new messages. The summary shows "Needs you (4)," with items such as a permit renewal expiring Friday and a change order; "Drafted and waiting (11)," replies ready for approval; and "Handled (48)," counted by category. A further section, "Handed off (3)," records mail passed elsewhere: 2 vendor bills go to `ap-processor` and 1 web form inquiry goes to `speed-to-lead`. In the example, Ray reads the whole summary in about a minute.